Where is (0, 0) on a photographed crossword? The developer of a puzzle-solving app needs to know before drawing Claude's boxes over the grid squares. She has learned that her 1000x750 photos get extra pixels during processing, assumed a centered border, and started subtracting a few pixels from every position.

That subtraction should be removed. Bounding boxes, click points and UI element locations from the Claude API are pixel positions with the origin at the top left of the image Claude processes, after any resize. Claude pads every image up to a multiple of 28 pixels, here to 1008x756, and all of the padding goes on the bottom and right. The origin stays put.

A 1000x750 photo is within the limits of every Claude model, so it isn't resized and the boxes can be drawn as returned. Only a downscaled image would need its coordinates scaled back.